**Our operators get a second approval prompt for the same custom tool call whenever our app reconnects to a paused Claude Managed Agents session. I expected `evaluated_permission` to flip to `allow` after approval.**

It doesn't flip. A call that you already approved still shows `ask`, so that value can't tell you whether a decision is pending. Before prompting anyone, check the session's events for your own `user.tool_confirmation` on that call. In `events.list()`, count it only if it has a `processed_at`. When the approval is there, send only the call's `user.custom_tool_result`, with no second confirmation.

Skip the call entirely if its thread has terminated, or if it already shows a result that your app didn't send.